Claude Desktop on Amazon Bedrock lets employees work in the Claude desktop app, including Chat, Claude Cowork and Claude Code. Requests from the app run through Amazon Bedrock in the company's own AWS account. Anthropic lists it among the ways to work with Claude and AWS, next to another employee-facing option, Claude Enterprise in AWS Marketplace.